**Worked example: moving a Claude API tool from Python to PHP**

A team has a price lookup tool written for the Tool Runner, a beta feature of the Claude SDKs. In Python the runner derived the tool's schema from the function signature, so nobody wrote JSON Schema. A move to TypeScript, Java, Go or Ruby would have kept automatic generation, from Zod schemas, annotated classes, `jsonschema` struct tags or `BaseTool` subclasses respectively. PHP works differently: `BetaRunnableTool` takes a hand-written schema and wraps a run closure around it. The same raw format serves the manual approach to tool use and SDKs that lack tool runner support.

The team writes this definition:

```json
{
  "name": "get_price",
  "description": "Look up a product's price. Call this when the user asks about current prices.",
  "input_schema": {
    "type": "object",
    "properties": {
      "product": {"type": "string", "description": "Name of the product"},
      "plan": {
        "type": "string",
        "enum": ["monthly", "annual"],
        "description": "Billing plan; defaults to monthly"
      }
    },
    "required": ["product"]
  }
}
```

Three choices went into it.

First, `plan` can take only two values, so the schema lists them with `enum`.

Second, a lookup cannot run without `product`, which makes it the only entry in `required`. The `plan` parameter stays optional and falls back to a default.

Third, the description ends with a trigger condition, a statement of when the tool should be called. The application runs on a recent Claude Opus model. Recent Opus models are more conservative about reaching for tools, and on them a trigger condition in the description gives a measurable lift in should-call rate, the rate at which the tool is called when it should be.